**Choosing a Command in the Slack Plugin for Claude Code**

The Slack plugin for Claude Code, found under partner-built/slack in Anthropic's knowledge-work-plugins GitHub repository, offers slash commands, which are typed instructions that begin with `/slack:`. The right one depends on what you have in hand when you start: a channel, several channels, or a topic.

*When you know the one channel you care about.* Use the channel summary command and give it that channel's name. It summarizes recent activity there.

```
/slack:summarize-channel <channel-name>
```

*When you need to catch up on several channels.* The digest command accepts multiple channel names separated by commas and returns a digest of recent activity across all of them.

```
/slack:channel-digest <channel1, channel2, ...>
```

*When you know the subject but not where it was discussed.* Supply a topic instead of a channel. This command looks across Slack channels for discussions about that specific topic.

```
/slack:find-discussions <topic>
```

*When you have something to tell people.* The announcement command also takes a topic, but it writes rather than searches. It drafts a well-formatted Slack announcement and saves the result as a draft.

```
/slack:draft-announcement <topic>
```

Two pairs are easy to confuse. The summary and digest commands both report recent activity, and the number of channels separates them: one for the summary, many for the digest. The discussion and announcement commands both take a topic, and their output separates them: existing conversations from the first, a saved announcement draft from the second.